**I was under the impression that my own claude.ai connectors only work when I DM Claude in Slack. Is there really no way to use them from a channel?**

There is a way. Claude Tag can use your personal connectors in a Slack channel, under two conditions: the task is your own, and you have allowed it. Until you give that approval, Claude works in the channel with the service-account connections an admin set for that channel, which authenticate the agent itself and are the same for everyone there.

Your impression matches the one-to-one DM case, where personal connectors apply because the DM runs on your own claude.ai account.